Growing demand for tools to create first-person content pushed one startup away from its original design. That design was a fixed questionnaire whose answers became copy, and the results came out generic. The team wanted something that would get sharper the more it learned about a person, so it moved to a dynamic system that develops a personalized model of a user's thinking about their domain. Anthropic's case study records this pivot at Pressmaster, a thought leadership platform that uses Claude.